Rosa maintains the infrastructure code for a logistics firm, and a colleague asks her to tune three of their agent's tools individually. She wonders how many knobs each one has.

The agent is an `anthropic_beta_agent` resource, which defines a Managed Agents agent in the Anthropic Terraform provider (anthropics/terraform-provider-anthropic, in public beta). Per-tool overrides go in the `configs` list under `tools.agent_toolset_20260401`. The `glob`, `grep` and `read` entries each accept exactly two attributes, both optional. `enabled` is a Boolean that makes the tool available to Claude or not, and `permission_policy` controls whether calls are auto-approved or require confirmation. Rosa will find no third setting on any of the three tools.

```terraform
tools = [{
  agent_toolset_20260401 = {
    configs = [
      { glob = { enabled = true } },
      { grep = { enabled = false } },
      { read = { enabled = true, permission_policy = { always_allow = {} } } },
    ]
  }
}]
```